# Reference card: what affects each advisor tool cache layer

The advisor tool (beta, type `advisor_20260301`) pairs an executor model with an advisor model on the Messages API. Its two prompt caches operate independently and respond to different settings.

**Executor layer**

- Controlled by: `cache_control` breakpoints. One placed after an `advisor_tool_result` block hits in a later request, as with any other content block.
- Not affected by: the result variant. Whether your client got `text` or `encrypted_content`, the executor's prompt holds the plaintext advice, so caching is identical.

**Advisor layer**

- Controlled by: the `caching` field on the tool definition.
- Affected by: `clear_thinking`, the context editing setting whose `keep` value decides how many thinking turns remain. Any value besides `"all"` shifts the advisor's quoted transcript each turn and produces misses. The damage is limited to cost, and the advice is just as good.

**Default `keep` behavior with thinking on and no explicit `clear_thinking`**

| Models | Default | Triggers these misses? |
| --- | --- | --- |
| Opus before Claude Opus 4.5 | `keep: {type: "thinking_turns", value: 1}` | Yes |
| Sonnet before Claude Sonnet 4.6 | `keep: {type: "thinking_turns", value: 1}` | Yes |
| Haiku through Claude Haiku 4.5 | `keep: {type: "thinking_turns", value: 1}` | Yes |
| Claude Opus 4.5 and later Opus | All turns kept | No |
| Claude Sonnet 4.6 and later Sonnet | All turns kept | No |
| Claude Haiku 5.5 | All turns kept | No |
| Claude Fable and Claude Mythos | All turns kept | No |

Setting `keep: "all"` preserves advisor cache stability.